Users of a note-taking app choose their Claude model from a dropdown. The developer plans to add instructions mid-chat without losing the prompt cache and needs an allowlist of models for that code path.

The Messages API feature is mid-conversation system messages (a `role: "system"` entry appended to `messages`), and it supports:

- **Fable:** `claude-fable-5`, `claude-fable-5-1`, `claude-fable-5-2`
- **Haiku:** `claude-haiku-5-5`
- **Mythos:** `claude-mythos-5`, `claude-mythos-5-1`, `claude-mythos-5-2`
- **Opus:** `claude-opus-4-8`, `claude-opus-5`, `claude-opus-5-5`, `claude-opus-5-6`
- **Sonnet:** `claude-sonnet-5-5`, `claude-sonnet-5-6`

The beta for mid-conversation tool changes, which offers and withdraws tools between turns, covers these same models, so one list serves both. For any dropdown entry outside it, the developer can migrate to a supported model or place the instruction in the top-level `system` field, accepting that editing that field invalidates the cache for what follows.